A developer at a grocery delivery startup edited some config files while tidying the containers that expose the order database to Claude. Now the link is down. The diagnostic shows that the outside network checks are fine, but the line labeled `local proxy` fails.

In a Claude Enterprise MCP tunnel, `local proxy` is one of the checks in the tunnel client's `doctor` command. When it fails, the next place to look is the proxy's logs: she takes the error there and looks it up among the proxy errors.

Because her install uses Docker Compose, there is an additional check. The `proxy.url` setting in `config/tunnel-client.yaml` must be exactly `http://mcp-proxy:8080`. If her cleanup changed the host name, the port or the scheme, she sets the value back to that address.